**Can a second deployment of one tunnel serve different servers?**

No. Suppose that a Claude Enterprise MCP tunnel already runs with routes named `docs` and `search`, and you deploy the stack again for that tunnel with Docker Compose. The new proxy config has to define `docs` and `search` just as the existing install does, and the new tunnel client config lists both names. The rule for another install of an existing tunnel is to use the same routes, which are the name-to-URL entries for the servers that the tunnel reaches.